**Q: I'm new to the Claude API and making a little assistant with its own name and voice. Where am I supposed to describe who it is?**

Put that description in the system prompt, the instructions you give Claude separately from the user's turn. Use it to define both the role Claude should take and the personality that goes with it. Doing so sets a strong foundation for consistent responses, which is what keeps Claude in character.

A short version for a company assistant could read:

```text
You are AcmeBot, the enterprise-grade AI assistant for AcmeTechCo. Maintain a professional, concise tone.
```

The first sentence establishes the role and the second sets the manner of speaking. You can build on that base with more detail about the character's background and traits.